A developer checking where agents can work with mounted files will find four supported platforms for Claude Managed Agents, each marked beta. They are Claude Models on Google Cloud (Anthropic managed), Claude Platform on AWS, Amazon Bedrock and the Claude API. Because Managed Agents as a whole is a beta feature, it has a dated beta header, and the exact value of that header is `managed-agents-2026-04-01`.